**Checklist for enabling `EagerInputStreaming` with Go's runner**

*Claude API Go SDK, beta streaming tool runner. The tool is already in my `[]anthropic.BetaTool`. What else is needed to switch on `EagerInputStreaming`? Steps only, please.*

Three steps:

1. Keep passing the tool in the `[]anthropic.BetaTool` slice given to `client.Beta.Messages.NewToolRunnerStreaming`.
2. Also add a `BetaToolParam` to `params.Tools`, where `params` is your `BetaMessageNewParams`. That entry sets `EagerInputStreaming` and repeats the values from the tool's `Name()`, `Description()` and `InputSchema()` methods.
3. Check the input inside the tool's handler, because the runner doesn't validate it against the schema.

The tool ends up described twice: once in the slice that the runner receives, and once in the `BetaToolParam` that carries the flag.